The Binder Gauntlet design brief asks Claude to use Anthropic's `binder-gauntlet` skill at every selection round, not just at the end. The skill's cheap checks are to be run on the current shortlist and allowed to change what is kept, dropped or redesigned, with a running list of what was set aside and why. The brief then asks Claude to cluster survivors by backbone shape and pick about thirty covering as many clusters as the scores allow. No sequence may be a close copy of the target or of anything in the supplied structures or controls.